**The Zoom Phone Environment Variable Reference in the Zoom Plugin for Claude**

The anthropics/knowledge-work-plugins GitHub repository contains a partner-built Zoom plugin, a Claude plugin for planning, building and debugging Zoom integrations. One of its skills deals with Zoom Phone, and that skill carries a reference of the standard keys that a Zoom Phone integration keeps in its `.env` file. The keys cover three areas: OAuth credentials, webhook verification and Smart Embed settings. Each standard key is listed with whether it is required, what it is used for and where its value can be found.

Two keys are required without any condition. `ZOOM_CLIENT_ID` is the OAuth app identity for the Phone APIs, and `ZOOM_CLIENT_SECRET` is used in the OAuth token exchange. A developer copies both from the same place in Zoom Marketplace: the General OAuth app, under App Credentials.

Webhook verification sits one level lower, as a recommendation. The secret used to verify webhook signatures can go under either of two names, `ZOOM_WEBHOOK_SECRET` or `WEBHOOK_SECRET_TOKEN`. Its value is the Secret Token, reached in Zoom Marketplace through Features and then Event Subscriptions.

Separate from these Zoom-specific keys, the reference lists a short group of common runtime keys. `PORT` and `NODE_ENV` appear with no condition attached. `NEXTAUTH_URL` and `NEXTAUTH_SECRET` are listed with the condition that they apply if the app uses NextAuth.